Sending the beta header once, when you create an agent, does not cover the calls that follow. If you assemble HTTP requests yourself, the later request that starts a session needs it as well, and so does every other request to a Claude Managed Agents (beta) endpoint. The default line to include is:

```
anthropic-beta: managed-agents-2026-04-01
```

Check the feature's own documentation page before relying on that default, because different header instructions given there are the ones to follow.